**I wrote a custom workflow for Claude Code that I use daily. How do I get it to my teammates?**

Post the skill file. A custom Claude Code skill is stored at this path, where `<name>` is the skill's name:

```
.claude/skills/<name>/SKILL.md
```

One example is a `/ship` skill that runs the tests and lint before committing. A skill is plain Markdown, so colleagues can adopt it as soon as they have the file. The Claude Code champion kit suggests sharing your most useful `SKILL.md` along with a one-line description of what it does, and estimates the effort at about five minutes per skill.